**Testing the Agent SDK's Postgres adapter on your own machine**

Exercising the Claude Agent SDK for Python's example Postgres session store locally takes two commands. First, launch a Postgres container with the password `postgres`:

```bash
docker run -d -p 5432:5432 -e POSTGRES_PASSWORD=postgres postgres:16-alpine
```

Next, hand that server's URL to the live-only test module through `SESSION_STORE_POSTGRES_URL`, which un-skips it. The module to run is `tests/test_example_postgres_session_store.py`:

```bash
SESSION_STORE_POSTGRES_URL=postgresql://postgres:postgres@localhost:5432/postgres \
    pytest tests/test_example_postgres_session_store.py -v
```